The Flipsnack connector for Claude can create a new flipbook collection in a user's Flipsnack account. It does so by importing a PDF, and the PDF is taken from a public URL. Flipsnack is a platform for creating, publishing and sharing digital flipbooks, and its connector requires admin access to a Flipsnack workspace on a paid plan.